When an integration rewrites an earlier turn, Claude API models with preserved thinking (Claude Mythos 5.1 and Sonnet 5.5+ among them) detect that later thinking blocks came from a different history. Two outcomes are possible. An application that must keep answering can accept a degraded result, giving up the reasoning that follows the edit; this temporary measure is `"drop_block"`. An application whose history should never change can treat any mismatch as a defect and have the request rejected; this is `"error"`. Both are values of the `prefix_mismatch_behavior` setting.